# Worked example: reading the history of a Claude Security finding

Suppose a team wants to know who closed a Claude Security finding and why. The Compliance API feed answers with two activity types:

```
GET /v1/compliance/activities?activity_types[]=claude_security_finding_updated&activity_types[]=claude_security_finding_deleted
```

One returned activity looks like this, with `actor` and the common fields left out:

```json
{
  "type": "claude_security_finding_updated",
  "action": "resolved",
  "finding_id": "find_...",
  "scan_project_id": "spj_...",
  "access_via": "organization_share",
  "resolution_reason": "duplicate"
}
```

**The action.** This type is recorded when a finding is resolved or reopened, and `action` is "resolved", "reopened" or "unspecified". The actor can be a user or an automated Claude Security process, which appears as a system actor whose service field names the process.

**The reason.** Because the action is "resolved", `resolution_reason` can be set. Its categories are "false_positive", "accepted_risk", "fixed", "duplicate" and "other". A later "reopened" record for the same finding would have no reason set.

**The authorization.** Here `access_via` is "organization_share", so the scan project is shared with the actor's organization. The other values are "owner" for the scan project's owner, "member" for an individually added member, "organization_admin" for an administrator of the organization's security scanning, "organization_capability" for an all-projects capability such as "Manage all projects" (which covers every project in its workspace), and "unspecified". The field is absent when an automated process made the change or when no project relationship was involved, and events recorded before its introduction omit it.

If a user then removes the finding, the feed shows `claude_security_finding_deleted`. That deletion is permanent. The record carries `finding_id` and `scan_project_id`, so it can be matched to the earlier updates, and it may include `access_via`.